# Briefing for Buyers: After the RFQ Has Gone Out

**Subject:** how the `supplier-quote-request` skill (Claude for Manufacturing plugin, anthropics/claude-plugins-official) handles late, competing and mismatched bids once a request for quote (RFQ) is with suppliers.

**Late suppliers.** Missing the due date earns a supplier the status `no response`, a count of days past due, and a chase draft, which is a follow-up email for the buyer to send. A quiet supplier is never recorded as `declined`. The sourcing event remains open, and the bid comparison says plainly that this bid is missing.

**Using one bid against another.** A buyer may ask to tell a supplier what a competitor offered. The skill instructs Claude to write the chase without that figure and to explain the omission. It regards the disclosure as the same leak as revealing the incumbent's price, which would hand bidders the number to land just under.

**Mixed currencies.** Bids that arrive in two currencies are not converted, and they are not ranked against each other.

**When Microsoft 365 mail is not connected.** Drafts come back to the buyer just as they always do, since the skill sends nothing in either case. What changes is intake: bids are pasted or uploaded, and the skill does not look for replies. A missing M365 document library is handled in a similar way, with the drawing and specification requested as uploads.

**When memory is not available.** The tracker of supplier responses is printed on every run and is not stored. The skill states this and asks the buyer to paste the tracker back in next time.